**Q: I'm new to managing Claude Desktop. How do I tell it "always use this exact ssh" instead of whatever happens to be on the user's PATH?**

A: Pin the OpenSSH installation with the `sshClientPath` setting, which requires Claude Desktop 1.46388.1 or later. Its value is the absolute path of the `ssh` program itself, for example `/usr/bin/ssh` on macOS or Linux. A directory or a relative path isn't what the setting takes. Without this pin, Claude Desktop runs the first `ssh` on the user's `PATH` for SSH remote sessions. For Windows devices, first check which SSH clients can be named in `sshClientPath` before you set a path.